**Q: Context editing vs. compaction on the Claude API. What does editing add?**

It adds two targeted strategies for more specialized needs. Server-side compaction, in beta for Claude 4.6 and later models and Claude Mythos Preview, summarizes earlier parts of a conversation on the server, and it is the feature to use when conversations regularly approach the context window limit. Context editing works on particular kinds of content instead:

- **Tool result clearing** clears old tool results in agentic workflows.
- **Thinking block clearing** manages thinking blocks from earlier turns.

An agent whose history is full of stale search results matches the first strategy. The second matters on models that keep previous thinking blocks, where a thinking block from a completed tool use cycle stays in context unless you clear it.